**We're about to let more people attest. Does that also let them remove attestations?**

Yes. A member who can attest on the Security posture page in claude.ai can also clear an attestation. The page asks for confirmation, and clearing then deletes the attestation's comment with no way to undo it, so brief new attesters on that.

They will find the action in the control's details: **Clear attestation** is in the actions menu at the end of the attestation's line. Some attestations show a button with a trash icon in place of that menu. One example is an attestation that has ended on an automatic control or an information-only control.